A geometry estimate in Claude for Manufacturing has an `approval.status` that the quote-build skill checks before using its hours. `confirmed` means the estimator passed Gate 3, the approval of that model, tolerance reading and operation list. `draft` means unconfirmed, and no hours derived from it reach a quote unless the estimator says so in the run; in that case the internal sheet records who said so and that the model was unconfirmed. A `drawing_revision_priced_to` that differs from the intake line's `revision` blocks, since such an estimate describes another part.